Before deciding whether a colleague should get a higher spending cap, Devon, an engineering manager, wants to know how that person's spending looks right now. His habit has been to ask the colleague for a screenshot, which is stale by the time he opens it.

The Claude API's List Spend Limit Increase Requests endpoint, `GET /v1/organizations/spend_limit_increase_requests`, attaches this information to undecided requests. Each pending request in the response includes a live `spend_summary` for the requester, meaning the person who asked for the increase. Devon can list the requests, look at those whose `status` is `"pending"`, and read the `spend_summary` object on each one. In the example response, that object carries fields such as `amount`, `currency`, `period` and `period_to_date_spend`. The live summary is promised for pending requests specifically, and those are the ones Devon still has to decide.